Listing the issues on a Jira Cloud board, backlog, sprint or epic should go through the enhanced, token-paginated endpoints under `/rest/software/1.0/`, since the older `GET` issue lists are deprecated. That guidance comes from the jira-api skill in Anthropic's claude-tag-plugins repository. The older lists belong to the Agile API, where paging uses `startAt` and `maxResults`, ordinary results sit under `.values`, and issue lists sit under `.issues`. Board, sprint and epic endpoints of that API live under `/rest/agile/1.0/`.

```
/rest/agile/1.0/      # startAt / maxResults; .values or .issues
/rest/software/1.0/   # token-paginated enhanced issue lists
```